**What value clears the spending cap on a Managed Agents scheduled deployment? We use Python and Java, plus the CLI in scripts.**

Send `"budget": null` for the deployment (Claude Managed Agents, beta). Each language spells it differently:

- Python: `budget=None`
- Java: `.budget(Optional.empty())`
- CLI: `--budget null`
- TypeScript: `budget: null`
- Ruby: `budget: nil`
- C#: `Budget = null`

In Python, the full call looks like this:

```python
client.beta.deployments.update(deployment.id, budget=None)
```

Clearing is reversible for a deployment: you can set a budget on it again later, which isn't the case with a session. As with any change to a deployment's budget, it applies to runs started afterward, and a session already running keeps the cap it started with.